**`mcp__<server>__<action>` in Claude Agent SDK hook matchers**

`mcp__<server>__<action>` is the name pattern that MCP (Model Context Protocol) tools carry when a Claude Agent SDK hook matcher is tested against them. A matcher is the pattern that decides which tool calls trigger a hook callback, in both the Python and TypeScript SDKs. The `<server>` part comes from the key under which you registered the server in the `mcpServers` configuration, written the way the MCP tool naming convention spells it. The parts are joined with double underscores:

```text
mcp__<server>__<action>
```